**Undoing plugin installation settings in the Claude Enterprise Plugins API**

An installation setting states who can use an organization-owned plugin. It is held either by the whole organization or by one group. The Plugins API, which is available to Claude Enterprise organizations only (and not to those with HIPAA readiness enabled), removes such a setting with this call:

`DELETE /v1/organizations/plugins/{plugin_id}/installation_settings/{target}`

The Enterprise Admin API key needs the `write:plugins` scope. One request removes the setting of one target. The plugin's `updated_at` stays as it was, and the removal is recorded on the Activity Feed instead.

What happens next depends on the target.

When `{target}` is the literal `organization`, the plugin loses its own organization-wide setting and goes back to inheriting the default of the marketplace that holds it. The field `organization_installation_preference_inherited` turns `true`, and later changes to the marketplace default apply to the plugin. Settings held by groups remain in place.

When `{target}` is a group ID beginning with `rbac_group_`, only that group's setting disappears. Its members then fall back to the organization-wide value, or to a setting held by another group that they belong to.

The inherited value can be read on the marketplace object, in `default_installation_preference`. For an organization marketplace, this field is the organization-wide value for each of its plugins that has no setting of its own, and it reads `not_available` if nobody ever set it. Removing the `organization` setting from a plugin in such a marketplace therefore leaves the plugin with `not_available` as its organization-wide value. On a member's personal marketplace the field is `null`.